**Q: We run a single-tenant install, but I think the multi-tenant signup flow still responds. Is that the kind of thing Claude Security's attack surface stage flags?**

Yes. The Default Attack Surface Reduction stage of Anthropic's Claude Security plugin for Claude Code calls this wrong-mode code: code for a mode the install is not in. Its examples are multi-tenant signup and activation paths on a single-tenant install, and installer and setup UI still reachable after installation.

Other patterns on the stage's candidate list include experimental or complex code reachable without explicit enablement, especially cryptographic parsing and verification of attacker-supplied material. Legacy client protocols that ship enabled but that no default workflow uses are also listed. In each case Claude is looking for code reachable in the default configuration but unused by any default functionality.